A department head overseeing both middle and high school history has noticed that end-of-class writing tasks keep turning into homework essays. She wants closing tasks that fit inside the period. In the social studies reference of Anthropic's `k12-lesson-plan-creation` skill (GitHub repository anthropics/k12-teacher-skills), the exit ticket is the task in which students answer the lesson's supporting question with evidence, and it is never meant to be a take-home essay. For grades 6–8 it is an evidence-based short constructed response of 1–2 paragraphs, which may include a claim plus two pieces of evidence. For grades 9–12 it is a claim with cited evidence and reasoning that acknowledges complexity, sized to the minutes remaining. An eighth-grade class therefore writes a paragraph or two, while a twelfth-grade ticket's length depends on how much of the period is left.